Hana maintains a migration tool that changes five labels on a Claude project at once. Worried that a bad value in the fourth label could leave the project half updated, she began writing rollback code to record old values and restore them after a failure.

For a single project, Update Project Tags removes that worry. The endpoint, part of the Claude Admin API and in beta for eligible Claude Enterprise organizations, is all-or-nothing on the project the request names: every change applies, or none does. If one value is rejected with an error such as `tag_value_not_on_list`, the other four changes are not applied either, and the project keeps its earlier tags. Hana can put all five changes in one `tags` map, correct whatever failed, and send the whole request again. The guarantee covers the project named in the request, so a loop over many projects still makes one request per project.